The codes `ip_allowlist_cannot_remove_last_range` (400) and `ip_not_in_allowed_range` (403) occur on the Claude Admin API's IP allowlist endpoints (beta) when the allowlist is on. The first means the new list is empty, so keep a range or turn off the allowlist in settings first. The second means your address isn't on the list, so send the request from a listed address. If you just added the range for that address, try again later.